A platform engineer at a logistics firm is scripting the setup of a new environment in Go. The script already has a vault's ID. It must now put a secret into that vault and afterwards fetch what the vault holds.

Two beta methods of the Anthropic Go SDK do this, and both use the path `/v1/vaults/{vault_id}/credentials`. `client.Beta.Vaults.Credentials.New` sends a POST and creates a credential, while `client.Beta.Vaults.Credentials.List` sends a GET.

```go
// newParams is an anthropic.BetaVaultCredentialNewParams
cred, err := client.Beta.Vaults.Credentials.New(ctx, vaultID, newParams)

// listParams is an anthropic.BetaVaultCredentialListParams
page, err := client.Beta.Vaults.Credentials.List(ctx, vaultID, listParams)
```

Here `cred` is an `*anthropic.BetaManagedAgentsCredential`. The list call hands back a page of results, so `page` has the type `*pagination.PageCursor[anthropic.BetaManagedAgentsCredential]` and is not a plain slice.